Hebbia's AI Strategy team handles the deployment side of Hebbia, the financial services AI platform powered by Claude. The team helps a customer firm roll out AI and manage the change that comes with it. The aim, as Hebbia's Claude Marketplace listing puts it, is that "people use it and it sticks."